Claude Code, Anthropic's agentic coding tool, changed its retry behavior for failed API requests in version 2.1.286. From that release, one limit covers a whole model call. With the default retry settings, a model call that keeps failing sends at most 14 requests. The changelog gives that figure for the default settings only.